**Research and structure versus licensed legal judgment**

Research, organization and structure are what the plugin claims to be good at, and licensed legal judgment on a user's specific situation is described as beyond any tool. That difference, presented as not being a disclaimer, is the stated basis for what non-lawyers are told: Claude will stop before they accept a settlement, close a matter, designate discovery documents, submit a privilege log, file a brief, issue or release a legal hold, respond to a subpoena or send a demand. It will ask about attorney review and write a short brief for that talk. This message is in the litigation-legal cold-start-interview skill (anthropics/claude-for-legal).